The system prompt of a freight-quoting agent was cleaned up last week for its new Claude model, yet the agent still calls its rate lookup repeatedly. The developer finds the likely reason in the tool's description, the text that tells Claude about the tool: it ends with "verify twice."

Text written for an older Claude model does not live only in the system prompt. The same stale patterns tend to appear in tool descriptions and skills, so both are worth auditing too. The patterns to look for are "verify twice," "be maximally thorough," mandatory step-by-step procedures, hand-rolled reasoning scratchpads and contradictory rules.

The stakes match those for prompts. In Anthropic's support-desk evaluation on Claude Opus 5, instructions followed too literally cost money, while text that no longer fit the model cost accuracy. The review should be repeated whenever the model changes.